Signing out of Claude Code from a background session became possible in version 2.1.323, and the effect is wide. All sessions on the computer are signed out, the stored MCP logins and plugin secrets are deleted, and the session itself ends. That matches the behavior in a terminal. The command responsible is `/logout`, which previously did nothing when it was issued in a background session.